An appointment-reminder platform for chiropractors runs in a HIPAA-enabled Claude API organization. A developer wants to give Anthropic a record describing each end customer and drafts fields that include a "condition being treated" note.

The user profiles API (`/v1/user_profiles`) holds this kind of record. Profiles are metadata about end customers and contain no prompts or outputs. The data sent is retained according to standard policy until the profile is deleted, and the API is not eligible for zero data retention (ZDR).

HIPAA-enabled organizations can use user profiles, but the API is not a HIPAA-eligible service, and protected health information (PHI) must not be included in profile data. The treatment note has to come out of the draft, along with any other PHI. The developer deletes a profile once it is no longer needed.